Two deployments of a competitor changelog summarizer lost the same configuration entry, the one that selects the address check. The Python service now refuses to open any URL, while the TypeScript service opens anything.

Both use the browser toolset, which is in beta in the Python and TypeScript SDKs, and both behave as designed. Passing `url_policy=None` in Python, or `urlPolicy: null` in TypeScript, makes the SDK refuse every `navigate` to a URL. A `None` or `null` read from configuration therefore can't leave URLs unchecked by accident.

TypeScript has a second empty value. `undefined` leaves the option unset, the same as not passing it, and without a URL policy the SDK checks no URL. The API doesn't filter the URLs Claude opens either. The TypeScript loader returned `undefined` for the missing entry. Changing it to return `null` makes that service refuse URLs until a real policy function is restored.